**I heard that Zoom's JWT app type is deprecated for the REST API. True, and are other people stuck on the move too?**

That is correct, according to the rest-api skill of the partner-built Zoom plugin in Anthropic's knowledge-work-plugins repository: the Zoom Marketplace JWT app type is deprecated for the Zoom REST API. Migration is one of the topics in the skill's checklist of common forum questions, under the heading of Server-to-Server (S2S) OAuth migration. Two asks are listed there: "How do I switch from JWT app type to S2S OAuth?" and "What is `grant_type=account_credentials` and `account_id`?"